**Q: How do I tell an agent in Claude Managed Agents what "finished" means for my task?**

Use outcomes. In Claude Managed Agents, outcomes are rubrics and graders that define and check what done looks like. The rubric is the list of criteria that you write, and the grader evaluates Claude's output against that list. For a task such as "optimize website performance," a rubric could contain three criteria:

- Lighthouse score above 90
- No render-blocking resources
- All images lazy loaded

With those criteria in place, Claude works on the site, gets the grader's feedback, and keeps iterating until the output meets them.